**Minimum job description for an eval script**

*I have test inputs and a grading rubric for my Claude-powered support bot. What does the thing that actually runs the eval need to do?*

Five jobs, in a script, a test file, or whatever suits your repo. The runner loads the inputs, runs your Claude app against each one, grades each output, writes per-case results to disk, and prints a summary line at the end.

That summary line should report the headline score together with a confidence interval. When a prompt change moves the score a little, the interval is what lets you judge whether you are looking at signal or noise. A bare number can't tell you that.